**Q: What exactly must be in an AWS KMS key policy for Claude's key verification to pass?**

Three things commonly break verification of a customer-managed encryption key (CMEK) on AWS KMS, and all of them concern the key policy.

First, the access has to be in the key policy itself. Granting Anthropic's role access through IAM instead doesn't work.

Second, the `org_uuid` condition must list your Anthropic organization ID as the plain UUID, with the `org_` prefix left off.

Third, a `compartment_uuid` condition must list the compartment ID of each workspace the key is attached to. A workspace missing from that list causes verification to fail.